`/v1/user_profiles/{id}/unlink`, the Claude API unlink endpoint for Linked billing (Claude Platform OAuth, beta), takes two identifiers in two places. The `{id}` path segment is the customer's user profile ID (`uprof_…`), and the JSON body's `oauth_app_id` is your app's client ID. In the cURL call below, `ANTHROPIC_AUTH_TOKEN` must contain the operator service account's access token.

```bash
curl https://api.anthropic.com/v1/user_profiles/uprof_01HV9Z/unlink \
  -H "authorization: Bearer $ANTHROPIC_AUTH_TOKEN" \
  -H "anthropic-version: 2026-10-21" \
  -H "anthropic-beta: user-profiles-search-2026-08-30" \
  -H "content-type: application/json" \
  -d '{"oauth_app_id": "clid_01ABcDeFgHiJkLmNoPqRsTuV"}'
```